**I noticed `execution_identity` on my Bedrock agent after archiving it. Isn't that just a copy of the creator info?**

It is a separate field with a different shape. In Anthropic's example response for the beta Archive Agent endpoint for Claude Managed Agents on Amazon Bedrock (`POST /anthropic/v1/agents/{agent_id}/archive`), `execution_identity` is an object with two keys:

```json
"execution_identity": {
  "role_arn": "arn:aws:iam::111122223333:role/ExampleAgentRole",
  "type": "aws_role"
}
```

Here `type` is `aws_role`, and `role_arn` carries the Amazon Resource Name of an AWS IAM role. The `created_by` field in that same example instead uses `"type": "role_actor"` with `arn` and `role_id`, and it names `ExampleRole`. Code that reads `execution_identity` should look for `role_arn`.